An infrastructure engineer at a pet supply store is setting up a place for a hosted shopping assistant's sessions to run, and it has to be able to reach the store's tool server.

The Managed Agents quick start for the shopping agent in Anthropic's commerce-agents repository creates that environment with one request. The config is `"type": "cloud"`, and networking is `limited`, with MCP servers allowed and the store's host listed:

```bash
H=(-H "content-type: application/json" -H "x-api-key: $ANTHROPIC_API_KEY"
   -H "anthropic-version: 2023-06-01" -H "anthropic-beta: managed-agents-2026-04-01")
curl -sS https://api.anthropic.com/v1/environments "${H[@]}" -d '{"name": "commerce",
  "config": {"type": "cloud", "networking": {"type": "limited", "allow_mcp_servers": true,
             "allowed_hosts": ["<YOUR_HOST>"]}}}'
```

The engineer replaces `<YOUR_HOST>` with the host serving the storefront MCP server. The requests carry `x-api-key`, `anthropic-version: 2023-06-01` and `anthropic-beta: managed-agents-2026-04-01`, since the API is in beta.